**Q: How does the GitLab token reach Claude's API calls in Claude Tag? I figured it gets handed to Claude inside the sandbox.**

The token is applied outside the sandbox. A component called Agent Proxy injects the personal access token on every API request that goes to your organization's GitLab host, and it does so at the network boundary outside the sandbox. When Claude lists issues or checks a pipeline, the request picks up the token as it crosses that boundary. The injection covers GitLab API requests: the token doesn't authenticate git, so cloning a private project or pushing over HTTPS still fails.